A subagent is a separate agent spawned to handle a sub-task, and on the Claude API it is the way to use a cheaper model without breaking the prompt cache. Switching models mid-session invalidates the cache, so the main agent loop stays on one model while the subagent runs the cheaper one. On Managed Agents, the subagent takes the form of a `multiagent` roster entry.